Replay protection in Workload Identity Federation on Claude Platform works per issuer and depends on the token's contents. If the identity provider's JWT includes a `jti` claim, it is good for one exchange, and presenting the same `jti` again is refused. If the JWT omits `jti`, the single-use rule does not apply to it. The behavior is on by default for an issuer, and the field that governs it is `check_jti`.